"March came in at AUD 12,400 net, up 6% from February" is the sample headline for a monthly summary, and it shows one rule of the format: a currency code, never a bare symbol. The full summary should run 150–250 words in plain English, suited to an owner's spouse or accountant rather than written as a CFO memo. It steers clear of jargon and explains terms like "MoM" (month over month). This is the profit and loss (P&L) narrative that Claude writes in Step 7 of Anthropic's month-end-prep skill, in the Small Business plugin.